The Admin API concerns an organization's resources. Anthropic released it for Claude Platform on November 21, 2024, allowing users to manage those resources programmatically, which means through code that calls the API. A developer who needs software to handle the management of a Claude Platform organization's resources uses this API for the job.